The team behind a language-learning product keeps a calendar reminder to replace its Claude secrets. Each time, someone copies new values to developer laptops, the CI system and the iPhone app's build, and one place usually gets missed.

Three Claude API authentication methods remove that chore for Claude Console organizations: CLI sign-in, Workload Identity Federation and App Attest. Each gives code a short-lived access token for one workspace in the organization, so no key exists to create, copy or rotate.

The team maps them by location. Developers on their own computers sign in with the `ant` CLI by running `ant auth login`. The CI system, which has an identity provider to vouch for its jobs, uses Workload Identity Federation. The iOS app uses App Attest. A Developer API key remains the option for a server with no identity provider, or for a tool that asks for a key.